**Q: I've got credentials set up in a couple of places and I honestly can't tell which key my agent is using. Does the TypeScript Agent SDK tell me?**

It does. Read `apiKeySource` on the `SDKSystemMessage` init message; its type is `ApiKeySource`, and it says where the API key for the session's requests came from. Claude Code reports one of four values:

- `ANTHROPIC_API_KEY`: the key in the environment variable of that name.
- `apiKeyHelper`: the key that your `apiKeyHelper` command returned.
- `/login managed key`: the key Claude Code stored when you logged in with a Claude Console account.
- `none`: no API key is in use, and the session authenticates some other way, such as a claude.ai login.